**Deciding whether the Runway Dev plugin fits a project**

Four questions help settle whether Runway Dev, a plugin in the Claude marketplace, suits a piece of work.

**Is the work a software integration?** The listing says the plugin is for developers integrating generative media into apps, products, tools and pipelines. Someone building video, image or audio generation into an app through Runway's API matches that description. The models reached this way include Runway's own and those of other providers.

**Where is the media expected to be generated?** Runway Dev offers integration guidance and account-management tools. Generation runs through the Runway API inside the developer's application. A person who wants the plugin itself to produce a finished clip is asking for something outside its stated scope, while a developer who is writing the application that calls the API is inside it.

**Is there a Runway Dev account?** The listing requires one for access to project resources, so a team that wants its coding agent to work with those resources needs the account first.

**Does the needed help fall within the skills?** Skills are the part of the plugin that supplies guidance. In Runway Dev they address the official SDKs and the integration of models, Model Routers, Recipes, Workflows and live avatars. A developer adding a live avatar to a product, or bringing a Workflow into a pipeline, is working on a topic that the skills cover.